Cost and latency are the two factors to set against multilingual quality when comparing Claude model tiers. Multilingual quality means how good a model's output is in the languages an application supports, and latency means how long responses take. Since all Claude models have multilingual support, no tier is ruled out on availability, and the comparison comes down to this balance. The Models overview on Claude Platform is the reference for comparing the tiers.